**Daily brief quickstart: what it is**

The Daily brief quickstart, found at `managed-agents/daily-brief` in the anthropics/claude-quickstarts GitHub repository, is a scheduled deployment on Claude Managed Agents rather than an app. Nothing in it runs as a long-running process. Its agent reads Slack channels and GitHub pull requests every weekday morning and posts one short brief to a Slack channel. Working with the project requires the `ant` CLI, version 2.0 or later, and `jq`.